**Q: I assumed the Omnicasa plugin for Claude was nothing more than a data connection to the CRM. Have I got that right?**

No, it includes more than the connection. Besides the Omnicasa connector, which connects to `mcp.omnicasa.com`, the Omnicasa plugin for Claude comes with three skills, each meant for a particular kind of task:

- `daily-briefing` gives a real estate agent the agenda grouped by property visit, along with due and overdue tasks.
- `listing-texts` writes, rewrites or translates property ad texts and descriptions in Dutch, French and English.
- `omnicasa-basics` holds the house rules for working in Omnicasa, the real estate CRM, with the omnicasa tools.